**Q: I was looking at the sample bridge table in the variance-analysis skill from Anthropic's finance plugin, and one driver shows 145% of the variance. That has to be a typo, surely?**

It isn't. The skill notes that an individual driver's percentage can exceed 100% when there are offsetting items. In its example, volume growth contributes +$800K against a total variance of +$550K, which is 145%, and negative drivers such as churn / contraction (-$350K, or -64%) pull the total back down.

That table is the bridge reconciliation table, which complements a waterfall chart. Each row lists a driver with its amount, its percent of the total variance and a running cumulative total. The last row is the total variance, here +$550K, shown as 100%.